`triage-inbox` is a skill included in the Gleap plugin for Claude, and it triages the Gleap support inbox. The skill finds what needs attention now, groups it by theme, and proposes an assignment and a priority for each ticket. Its description says to use it for requests such as triaging or reviewing the queue.